**Switching from the connector setting to split metadata**

*We first used Tunnel OAuth configuration for our tunneled MCP server in Claude Enterprise. Both OAuth metadata documents now list tunnel hostnames. I just wait a few minutes, yes?*

Waiting doesn't cover your case. Split metadata works with a connector that has **Tunnel OAuth configuration** off, and yours has it on. Ask an Owner to remove that connector and add it again with the setting off, and warn members that they have to connect again. The 5-minute wait applies to any other existing connector: after it, Claude reads the metadata again at the next sign-in. If the MCP server had no connector at all, an Owner would add one with the setting off.